A maintainer publishes a Claude Code plugin through a marketplace and has decided to give it a better name. His worry is the people who installed it under the old name, whose settings still refer to that name.

Claude Code 2.1.193 improved plugin auto-rename for this case. A marketplace can carry a `renames` map, and since that release Claude Code follows these maps automatically. When it does, it updates the user's settings to the plugin's new name.

In practice, once the marketplace's `renames` map covers the change, a user on Claude Code 2.1.193 or later gets their settings moved to the new name automatically. The maintainer does not have to ask each of those users to find the old name in their settings and replace it by hand.